Tracking API usage per account is possible for admins when each key acts as one particular user or one particular service account. In the Claude Console, two key types are built this way, according to Anthropic's changelog. They are personal keys, which act as the user, and service account keys, which act as the service account.